`data_residency` is a nested object inside the `Workspace` object returned by the Claude API's Get Workspace endpoint (`GET /v1/organizations/workspaces/{workspace_id}`). It contains `allowed_inference_geos`, `default_inference_geo` and `workspace_geo`. In Anthropic's example response, these three are set to `"unrestricted"`, `"global"` and `"us"`, in that order. An excerpt of the response:

```json
{
  "data_residency": {
    "allowed_inference_geos": "unrestricted",
    "default_inference_geo": "global",
    "workspace_geo": "us"
  }
}
```